**Q: Where can I check when our Claude plan renewed, and whether it went monthly or annual?**

The Claude Compliance API logs a `subscription_renewed` activity when a subscription is renewed. Pull those records from the activities endpoint:

```
GET /v1/compliance/activities?activity_types[]=subscription_renewed
```

For the monthly-or-annual question, read `billing_interval`, which gives the billing interval with values such as monthly or annual. The `plan_type` field gives the plan type being renewed into, for example team. Both are optional strings that may be null, and the values mentioned here are examples, so don't hard-code them as the complete set. The optional `created_at` field is the one to read for timing.